**The tlsTerminate test fixture CA in sandbox-runtime**

`ca.crt` and `ca.key`, found in `test/fixtures/tls-terminate/` of the anthropics/sandbox-runtime GitHub repository, make up the tlsTerminate test fixture CA. They are a self-signed certificate authority (CA) meant only for tests, and `test/sandbox/mitm-ca.test.ts` is the test file that uses them. The private key, `ca.key`, is committed to the repository on purpose. It is never used outside the test suite, and nothing must ever trust it.